The circuit breaker in Inference hooks, a Claude Enterprise feature, halts enforcement when your AI security server keeps failing. It trips on sustained webhook failures (timeouts, non-200 statuses, unusable bodies, unreachable endpoints) that are attributable to that server. After the trip, Anthropic stops calling the server for verdicts on requests. Every request is then governed by the organization's failure handling setting, which either blocks it or lets it proceed without inspection.